**Q: How do I verify the plugin hook actually runs after rollout?**

For a plugin that Claude Code managed settings install in Claude Desktop on 3P, test with a fresh user:

1. Sign in to a device as a user who has never loaded the plugin.
2. Send a first message in a new task, and check that the hook ran.
3. Send a first message in a new Code session, and check that the hook ran there too.

An explicit check matters because a failure can be silent. If Claude Code can't clone the plugin's marketplace, the session continues without the plugin and its hooks, and nothing in the conversation says so.